Temperature controls the randomness of a model's output generation. The Claude Cookbook's "Retrieval augmented generation" guide, published July 2, 2024, records this definition in its evaluation output, where the judge model, Claude 3.5 Sonnet, found that the generated answer and the reference answer shared this core concept and marked the generated answer correct.